The developer of a podcast analytics service improved the agent that writes weekly listener reports. Friday's scheduled report nevertheless came out in the old style, as though the edit had never been saved.

The edit was saved, but the schedule is still on the earlier version. In Claude Managed Agents (beta, header `managed-agents-2026-04-01`), a scheduled deployment, which creates a session whenever its cron schedule fires, keeps its agent version even when the agent changes.

Deployment run records include the agent and its version, as in this fragment:

```json
"agent": { "type": "agent", "id": "agent_01ghi789", "version": 3 }
```

To pick up the new behavior, update the deployment and pass the same agent ID in the `agent` field, here `agent_01ghi789`. Sending the unchanged ID moves the deployment to the agent's latest version. The podcast team can add that deployment update to its routine for releasing agent changes.